**I'm writing an MCP client. How do I tell the server I can cope with getting a pollable handle back instead of an immediate result?**

Declare the Tasks extension in the capabilities that travel with each request. Under SEP-2663 (created 2026-04-27), the declaration sits in the request's `params._meta`, next to your other parameters:

```json
{
  "params": {
    "_meta": {
      "io.modelcontextprotocol/clientCapabilities": {
        "extensions": {
          "io.modelcontextprotocol/tasks": {}
        }
      }
    }
  }
}
```

This per-request form of capabilities is the updated one from SEP-2575, Make MCP Stateless. The empty object is enough to signal support. SEP-2663 has Final status and records the design as accepted, so confirm the details against the current MCP specification.